Extra runtime and bridge checks are needed when a Zoom Meeting SDK integration runs on Web, React Native or Electron. These three are grouped as "wrapper platforms" by the Meeting SDK Web Client View 5-Minute Preflight Runbook, a document in the Zoom plugin for Claude under `partner-built/zoom-plugin` in Anthropic's knowledge-work-plugins repository, which raises the point while the developer is confirming the integration surface.